Local MCP is the type of Model Context Protocol (MCP) server that runs on the user's own device. It suits desktop integrations and local tools. Like any MCP server, a local one exposes its capabilities to Claude as tools, resources, and prompts. The other type, remote MCP, differs in being hosted on the internet and in suiting web services and cloud applications.